Five hex colors, one radius, one named font, one hover transition and an ordered list of page parts can replace a loose request for a certain mood. For a supplement-brand landing page, the colors are `#E9ECEC, #C9D2D4, #8C9A9E, #44545B, #11171B`, and the radius is 4px on cards, buttons, inputs and media frames. Alumni Sans SC covers the sub texts, `transition: all 160ms ease out` governs button hovers, and the order is hero, benefit grid, ingredients, CTA. These values come from Anthropic's example of a concrete design brief for Claude Opus 4.8, a model that follows explicit specs precisely.